**Just installed the SAP HANA CLI plugin in Claude Code. How does it know which database to talk to?**

You have to configure your SAP HANA connection credentials after installing, and there are two routes. The SAP HANA CLI plugin checks `default-env.json`, `.env` and other standard sources for connection details, so credentials can be supplied through those. The alternative is interactive setup, which you start by running:

```
npx hana-cli connect
```

That command belongs to hana-cli, the open-source project that the plugin wraps. With the credentials in place, you can move on to asking Claude about your SAP HANA database in ordinary language.